**Message sequence for the advisor nudge (Python)**

The advisor nudge, a reminder for an executor model to call Claude's beta advisor tool, comes third in a sequence: assistant turn, user message with `tool_result` blocks, then the reminder in its own user message.

```python
messages.append({"role": "assistant", "content": response.content})
messages.append({"role": "user", "content": results})     # tool_result blocks
messages.append({"role": "user", "content": NUDGE_TEXT})  # the reminder string
```

The Messages API accepts consecutive user messages. On Claude Haiku 4.5 and Sonnet executors, Anthropic's testing found this shape equivalent to a sibling block in the same message, and it keeps the reminder distinct from tool output.